**Q: So for Zoom Tasks, deleting a task has its own scopes, separate from the ones for reading tasks. Have I got that right?**

You have. Zoom's classic OAuth scopes, as listed in the Zoom plugin's reference file in Anthropic's knowledge-work-plugins repository, give deletion a dedicated pair: `tasks:delete` for a user's tasks and `tasks:delete:admin` for an account's tasks. Each is associated with the "Delete a task" API. Reading has a parallel pair. The `tasks:read` scope gets a user's tasks and `tasks:read:admin` gets an account's tasks, and both cover the same two APIs, "List tasks" and "Get task details".